A city transit planning tool relays Claude's replies through a homemade proxy that reads the raw stream from the Claude Messages API. Its author needs to know what arrives, and when, once a reasoning summary is requested.

An example stream from Claude Opus 5.6 with `thinking` set to `{"type": "adaptive", "display": "summarized"}` runs in this order:

1. `message_start`
2. `content_block_start` (type `thinking`, index 0)
3. `thinking_delta`, carrying the summary
4. `signature_delta`, which the API uses to verify the block's integrity
5. `content_block_stop`
6. `content_block_start` (type `text`, index 1)
7. `text_delta`
8. `content_block_stop`
9. `message_delta` with `stop_reason` `end_turn`
10. `message_stop`

The three delta types arrive inside `content_block_delta` events. The example is shortened, and a block can have many deltas. The proxy should also allow for `ping` events, unknown event types, and streams with no thinking block, since Claude determines whether to think.